To stop Claude Code from sending usage metrics or error reports, a user sets an environment variable. It can be defined in the shell, or placed under the `env` key of a settings file so that it lives with the rest of the configuration. The variables that serve as these switches are `DISABLE_TELEMETRY`, `DISABLE_ERROR_REPORTING` and `CLAUDE_CODE_DISABLE_NONESSENTIAL_TRAFFIC`.